`null` values in both `stop_details.fallback_credit_token` and `fallback_has_prefill_claim` mean that a Claude refusal offers no token to redeem under the fallback credit beta. Causes include a request that is part of a batch, a model that doesn't support fallback credit, and a refusal that comes after a tool call that didn't match your schema. Turning on `resumption` has the same effect, and such a request is resumed on another model instead.